Ravi runs a small genomics core. Claude helps him format reports when he sits and prompts it step by step, but the moment he walks off to load a sequencer, nothing more gets done.

AI Fluency for Scientists (beta), a Claude Academy course, explains why: in a chat you direct every step, so the AI saves you time only while you are there. Its section "Learn to work agentically" offers the alternative. Working agentically means handing over a whole workflow, and the section also teaches how to know whether you can trust the result. By its end, Ravi would have a tested skill that does part of his work the way he would, and an agent that reports on his field every week.